**How do my Kobiton credentials get onto my machine when using Claude's Testing plugin, and where do they end up?**

The `/setup` command handles it. This command belongs to the Testing plugin in the Claude marketplace, the plugin that connects Claude to the Kobiton mobile testing platform. It fetches Kobiton credentials from the authenticated MCP server and then writes them to this file:

```
~/.kobiton/.credentials
```

The MCP server that `/setup` draws from is described as authenticated, and it is the origin of the credentials that land in that file. The plugin's second command, `/doctor`, includes credentials among the things its read-only health checks examine.